**My director asked how much of last week's Claude spend came from each product, and then which models and people drove it. Is there one place in the government admin portal that slices things that way?**

Yes. In the Claude government organization admin portal, the **Breakdown** tab of the **Analytics** page, currently in beta, shows usage and estimated spend by member, by product, or by model. You choose which days it covers, in a range of up to 31 days. For your director's request, set **First day** and **Last day** to last week, use **Group by** to view the figures by product, and click **Apply**. Then change the grouping to see models or members. The days are UTC days, and the spend figure is an estimate.